**Q: Claude Haiku 5.5, thinking disabled, effort `high`. It's fine until I change effort partway through a conversation. Bug?**

It's a rule of the model. With thinking off, Claude Haiku 5.5 doesn't allow a per-message effort change, and the Claude API returns a 400 when you make one. Hold a single effort level while thinking is disabled.

That level has a ceiling too. `thinking: {type: "disabled"}` is accepted at `high` or below and returns a 400 at `xhigh` or `max`. Your starting configuration is valid, which is why the early turns succeed:

```json
{
  "thinking": {"type": "disabled"},
  "output_config": {"effort": "high"}
}
```